A Claude Agent SDK `SessionStore` that keeps session summaries follows two rules about them. The timestamp records when the summary sidecar was written to storage, and it has to come from the same clock source as the `mtime` values returned by `listSessions`. The payload belongs to the SDK, so the adapter saves it exactly as given without reading meaning into it. These are the `mtime` and `data` fields of `SessionSummaryEntry`, alongside the session identifier (`sessionId` in TypeScript). In Python:

```python
class SessionSummaryEntry(TypedDict):
    session_id: str
    mtime: int
    data: dict[str, Any]
```